# Questions and answers: unset values in Claude Desktop managed configuration

Leaving a managed key out of a Claude Desktop configuration has its own defined behavior, and some of that behavior changed in December 2026.

**If `toolSearchEnabled` is unset, is tool search on?**
One case changed with v19.56994.1 (2026-12-22). Where the base URL of Amazon Bedrock or Vertex AI is Amazon's or Google's own host, a VPC endpoint for instance, an unset value turned on tool search along with Claude Code's other experimental betas.

**What did `false` gain for that key?**
A week earlier, v19.28495.1 (2026-12-15) changed `toolSearchEnabled` so that `false` also leaves out the beta value `per-turn-control-2026-07-01`.

**With `mcpToolTimeoutSec` unset, does a slow approval use up the time limit?**
For calls in the Claude tab to MCP servers that exchange files, it no longer does. Version 19.56994.1 stopped counting the user's approval and the file transfers toward the 180 seconds.

**Can such a call then run without limit?**
No, two limits apply. The server must still answer within 180 seconds, and the whole call can take up to an hour. A user who takes four minutes to approve a file has passed 180 seconds, but none of that wait is counted toward them.

**What is the value of `chatsAndSessions` when nobody sets it?**
It is `off`. This option belongs to the beta setting `usageTags` and also accepts `optional` or `required`. Version 19.28495.1 added it together with a second option, `header`.